**Token totals that come out too high on streamed requests**

A dashboard that shows more output tokens than expected for streamed Claude Messages API calls may be summing numbers that are already totals. Near the end of a stream, one or more events deliver top-level changes to the final `Message`, such as `stop_reason: "end_turn"`, together with a `usage` field like `{"output_tokens": 15}`. Those counts are cumulative, which means a later value already includes the earlier ones. The events in question have the type `message_delta`.